**We're setting up Claude Desktop for the first time and haven't saved anything in the Enterprise Admin Console yet. I tried to fetch the config through the Admin API, expecting an empty document, and got 404. Is something broken?**

Not necessarily. A read from the Admin API's `desktop_config` endpoint returns `404` while no configuration has been saved, so the status is expected at this stage. For the first write, set `expected_version` to `0`, the value for "nothing saved yet", send `config`, `status`, and `group_settings`, and give actual values for any headers. Rule out the other meanings of `404` as well: a key created in an organization other than your Claude Desktop deployment's, an absent `x-api-key` header, or a malformed key.